Mixing up the realm's issuer URL and the MCP server's URL is a possible slip, because both are entered as audience values when Keycloak is configured for self-hosted Claude Managed Agents. The MCP server's URL goes in **Included Custom Audience**, on the **Audience** mapper of every client scope. The realm's issuer URL, something like `https://keycloak.example.com/realms/tickets`, is what the provider maps to on the deployment client's **Advanced** tab, under **Custom audience mapping**.